**Q: What's inside the docker-memory container, and what does `worker.py` take care of?**

The image in Anthropic's claude-quickstarts docker-memory demo starts from `python:3.12-slim`. It adds the `anthropic` SDK, version 1.9.0 or later, along with `rg`, `git`, `curl` and `jq`. Each container receives a per-session secret from the host. `worker.py` pulls the sessions token out of that secret and calls `EnvironmentWorker.handle_item()` from the SDK. That call covers four jobs: downloading and syncing the memory store, dispatching tools, sending the lease heartbeat, and force-stopping on exit.